**The loop exited, so the stream finished fine, right?**

*When `stream.Next()` stops my `for` loop, I've been treating the Claude response as done and moving on. I only print text as it comes in. Go SDK, Messages API.*

Add one more line before moving on. A `for stream.Next()` loop in the Claude API Go SDK is followed by a check of `stream.Err()`:

```go
stream := client.Messages.NewStreaming(ctx, params)
defer stream.Close()
for stream.Next() {
    // handle stream.Current()
}
if err := stream.Err(); err != nil {
    log.Fatal(err)
}
```

The check belongs there whichever job the loop body does. A loop that prints `anthropic.TextDelta` text ends with it, and so does a loop that builds the final message with `message.Accumulate(stream.Current())`. In the accumulating version, the error returned by `Accumulate` is also checked inside the loop.